**When one token stops being enough in Claude Managed Agents**

A single-tenant app can get by with one token written in when the session is created. Add end users and that shortcut breaks: every user now needs an individual GitHub credential, and the app must keep those credentials apart. Claude Managed Agents solves the problem with vaults, each of which holds one user's credentials and is referenced by ID on that user's sessions.